`user_profile_billing_not_authorized` and `user_profile_not_billable` are two HTTP 403 error codes of the Claude Messages API (`POST /v1/messages`). The first means that the customer represented by the request's user profile has not authorized the caller to bill them, or that the authorization used by the request's credential has ended; the response does not say which. The second means that the request's user profile cannot be billed, with no more specific error code and no stated reason.